**Our app already calls the Claude API without telling users much. Can we quietly flip on web browsing the same way?**

No. Before you enable the browser use tool (`browser_toolset_20260801`) in a product, inform end users of the relevant risks and obtain their consent.

Browser use carries risks that standard Claude API features don't. Claude reads and acts on live pages from the open web, any of which can contain text written to manipulate it, and its actions can have real effects. This upfront consent is separate from the human confirmation your code should still collect before consequential calls such as purchasing, modifying accounts, messaging, or accepting terms.